**Does a Claude Code background session inherit the LLM gateway from my shell?**

*I set my LLM gateway in the shell, so I figured every background session picks it up. One that I opened from a different folder says there is no gateway.*

That assumption doesn't hold for a session opened from another folder. An LLM gateway that is set in your shell isn't passed to a Claude Code background session opened from another folder. Claude Code reports the situation with one of two messages:

```
No LLM gateway: a gateway set in your shell isn't passed to a session opened from another folder
No LLM gateway: opened from another folder · respawn from <folder>
```

The second form names a folder in place of `<folder>` and tells you to respawn the session from that folder.